**`claude-opus-5-5` and `claude-sonnet-5-5` in the Anthropic TypeScript SDK**

`claude-opus-5-5` and `claude-sonnet-5-5` are model names that the Anthropic TypeScript SDK added in two consecutive releases. Version 0.128.0, dated 2026-09-22, added support for `claude-opus-5-5` along with inline tool definitions and MCP tool-list pinning (beta), where MCP stands for Model Context Protocol. Version 0.129.0 followed on 2026-09-28 and added `claude-sonnet-5-5`.